The Claude Team plan requires the person who creates the account to sign up with a business email address. An address on a public domain such as @gmail.com, @yahoo.com or @hotmail.com is not accepted for the account creator. That restriction covers the creator only: those same public domains can be added as permitted domains so that other members of the organization can use them.